# Reference: block types in `lesson.json`

Every page that the `k12-lesson-plan-creation` skill (anthropics/k12-teacher-skills) describes in `lesson.json` is built from blocks. The schema lists these types:

- Text and headings: `paragraph`, `labeled`, `h2`/`h3`, `phase_header`, `list`
- Marked content: `callout`, `source_card`, `cards`
- Tables and drawn items: `table`/`data_table`, `fill_table`, `number_line`
- Writing space: `answer_box`
- Arrangement: `group`, `columns`, `page_break`
- Registered content: `from_shared`

A `callout` takes one of four kinds:

```
{type: callout, kind: special|student-task|teacher-note|student-note, label, text}
```

Blocks are picked by what the content is, not by how it should look, because the types form a content inventory and do not describe a layout. Their meanings are plain:

| Block | What it says |
|---|---|
| `answer_box` | There is room to write here. |
| `callout` | This is a task, a note, a support or the standard. |
| `fill_table` | Students fill in a grid. |
| `cards` | These are parallel items. |
| `group` | These blocks stay together. |
| `page_break` | A new page starts. |

How those meanings become a page depends on the output path. On the Word path the file is rendered block by block. Claude Docs and Design pages are instead made from it, and there the skill leaves Claude free to render each block in whatever way serves the page, while making Claude responsible for jobs the Word renderer handles by itself, including answer-box sizing and ruled lines.

One callout is assembled automatically. Pulling the key `standard` with a `from_shared` block combines `standard_code` and `standard_text` into the target-standard callout. No other key name has special rendering, so items like a misconceptions table or a vocabulary list are blocks the author composes.